**Q: I'm building my first multi-turn chat on the Claude API. Responses sometimes contain thinking blocks. What exactly do I store for the next request?**

Store the whole assistant turn, exactly as the Claude API returned it, with its thinking blocks included. On the next request, pass those thinking blocks back unchanged. The guidance for migrating to current Claude models is to keep history append-only, which means that new turns go on the end and what is already there stays as it is.

There is a concrete penalty on models with preserved thinking. Editing earlier messages, rebuilding the system prompt or tools, or summarizing earlier turns in place invalidates every later thinking block, and the request can get a 400 error.